**Commands that stopped running unprompted in Claude Code on July 18, 2026**

Two groups of commands that Claude Code had let through without asking started to need permission in version 2.1.214. One group redirected the container daemon with `--url`, `--connection`, `--identity` or Podman's remote mode; these were `docker` commands, and the Podman `docker` shim was covered too. The other group had been auto-allowed as read-only and lost that status when it used `-f`/`--files-from` or `-m`/`--magic-file`; these were `file` commands.